**Q: Isn't it enough for an MCP tool description to state what the tool does? That's all I've ever written.**

That covers only one of three things Claude needs. When someone asks for something, Claude reads each tool's description to decide which tool, if any, can help. A good description answers all of these:

- **What it does:** the job the tool performs, such as finding available rooms.
- **When to use it:** the situations where this tool is the right choice, along with those where Claude should use another tool or no tool.
- **What it can't do:** limits Claude can't see for itself, such as information the tool doesn't return.

A room-search description with only the first item leaves Claude unsure whether the results account for projectors or show who booked a room.